# Adding repositories and connectors to a running self-hosted session

A Claude Code self-hosted environment runs cloud sessions on runners, the processes an organization deploys inside its own network. The feature is in public beta on Team and Enterprise plans. Repositories and connectors both behave differently depending on whether they were in place when the session began.

**Repositories.** Those selected at session creation are cloned by the runner, or by the operator's `checkout` lifecycle hook if one is in use. A repository added partway through takes another route: Claude clones it itself, running `git clone` over HTTPS. If the runner was started without `--use-anthropic-git-proxy` and nothing on the host can read that repository, the clone ends in a git authentication error. Choosing every repository the work will need at creation keeps cloning out of Claude's hands and avoids the failure.

A late addition has a second consequence, which shows up only on resume. At that point the `checkout` hook runs for the added repository along with the original ones, and for the added one the variable `CLAUDE_RUNNER_REPO_REF` is empty. Hooks have to be written to cope with that empty value.

**Connectors.** These are the claude.ai connectors, such as GitHub, Slack and Linear. A self-hosted session lists only connectors that the user has already connected in claude.ai Settings, so one that was never connected there is absent. The remedy has two steps in a fixed order: connect it in Settings, and then start a fresh session, which is what picks up a newly added connector.